Suppose an eval of a Claude API application logs a broken tool call in the same results column where it logs real answers from the model. Anyone reading that column will blame the model for a fault in the surrounding code. The same misattribution follows from an infra error, a response that was truncated, or a delay caused by retries. This mixing of non-model artifacts with true model results is called conflation, and it is the main way that an eval harness (the scaffolding code wrapped around the model call) goes wrong.